**Just checking: in the Claude platform's beta Analytics API, `cost_report` is the USD-over-time endpoint, and it's labelled Legacy?**

Correct on both points. Its name in the beta organization Analytics API is Get Cost Over Time, and the request is:

```
GET /v1/organizations/analytics/cost_report
```

What comes back is cost in USD over time across a date range, and the description opens with "[Legacy]". Two other cost endpoints sit beside it. Get Per-User Cost at `/v1/organizations/analytics/user_cost_report` is also Legacy and gives cost per user. Get Cost By Dimension at `/v1/organizations/analytics/cost` breaks USD cost out by dimension and has no Legacy label.